The `study-plan` skill in the Law Student plugin of Anthropic's claude-for-legal repository forces a life-context sanity check. After the student names a number of weekly hours, Claude is told to ask about job, family, commute and other commitments, and then to describe the load as realistic, tight or unsustainable. The check is not skipped even when target hours were already captured at cold-start, the plugin's first-run interview. If it produces a lower number, the plan uses that number and notes the adjustment in the `confidence_flags` block.